Linking a slowdown to the recent changes associated with it, and recommending fixes aimed at root causes instead of symptoms, are capabilities Anthropic claimed for its terminal coding tool in October 2025. The company also said the tool examines the whole codebase autonomously. These claims about Claude Code appear in the claude.com article "Optimize code performance quickly."